**Working with a vector database from inside the editor**

A developer who wants to manage vector indexes, query stored data in natural language, or quickly prototype a semantic search application can do that work inside Claude Code, without switching away from the editor. The tool offered for this in the Claude plugin marketplace on claude.com is the plugin named Pinecone, which brings the Pinecone vector database directly into the Claude Code workflow.